On a Thursday night, a graduate student writing a small agent client hits a question about how her program should find the workflow instructions a server offers. The next live call with the people designing this is on Tuesday, and she has been guessing maintainers' email addresses in the meantime.

There is a chat channel for this work. The Skills Over MCP Working Group, which defines how agent skills (structured instructions for agent workflows) are discovered, distributed and consumed through the Model Context Protocol (MCP), has a Discord channel named #skills-over-mcp-wg. Its link is https://discord.com/channels/1358869848138059966/1464745826629976084. She can bring her question to #skills-over-mcp-wg on Discord, and she can still attend the group's weekly 60-minute Tuesday Working Session, which is open to all participants.